**Design note: the chunk selection stage of a Claude RAG pipeline**

**Position in the pipeline.** Retrieval-augmented generation (RAG) gives Claude parts of a document along with a user's question. The stage described here comes directly after text chunks have been extracted from the document. Its input is the full set of chunks and a question, for example "How many bugs did engineers fix this year?" Its output is the set of chunks most relevant to that question, which are then placed in the prompt with it. The stage is a search across all chunks.

**Components.** The stage needs its own model. Generating embeddings directly is something Claude can't do, so the design includes a specialized embedding model in addition to Claude.

**Data produced.** The embedding model takes text as input and outputs a long list of numbers, called the embedding, which represents the meaning of that text. According to the Claude Academy course on Claude with Google Cloud's Vertex AI, every number falls between -1 and +1. The question and each chunk are passed through the model.

**Selection method.** Relevance is determined by comparing embeddings mathematically to measure similarity. The individual numbers are opaque to people, and the design does not depend on reading them. It depends on the fact that embeddings capture semantic meaning in a way that makes two pieces of text comparable.

**Flow.**

1. Embed each extracted chunk.
2. Embed the user's question.
3. Compare the question's embedding with the chunk embeddings.
4. Put the most relevant chunks and the question into Claude's prompt.